**Onboarding people to Claude Code with a Console account**

Getting a new teammate into Claude Code on a Console account involves no manual key creation; API keys should not be made by hand in the Claude Code workspace. On the teammate's side, the step is to type `/login` in Claude Code and choose the right Console account. What makes that work is membership in the Console organization under either the Developer role or the Claude Code User role.